**I expected my agent's MCP server to show up as a plain URL. How does one appear when I retrieve a Managed Agents agent on Amazon Bedrock?**

In the example response of the Get Agent (Amazon Bedrock) endpoint in the Claude API beta, the MCP server is identified by a gateway ARN and shows no URL. The entry in the `mcp_servers` array has the type `aws_agentcore_gateway`, a `name` and a `gateway_arn`:

```json
"mcp_servers": [
  {
    "gateway_arn": "arn:aws:bedrock-agentcore:us-east-1:111122223333:gateway/example-gateway-a1b2c3d4e5",
    "name": "example-mcp",
    "type": "aws_agentcore_gateway"
  }
]
```

The name `example-mcp` also appears in the example's `tools` array, as the `mcp_server_name` of an `mcp_toolset` entry.